The smallest way to let Claude call tools from code is to run that code right in the application, which needs little re-architecting and keeps full control of environment and instructions. Skipping the sandbox means executing untrusted code unprotected, and code injection through tool calls becomes a possibility. The route therefore suits an application that can safely run arbitrary code and for which Anthropic's managed programmatic tool calling on the Claude API is not a fit. It is known as client-side direct execution.